# Code review: a Python cost estimator for Claude requests

This helper calls no API. It computes a price in USD per million tokens for a Claude request.

```python
def cache_read_price(base_input, batch=False, fast=False, us_only=False):
    price = base_input * 0.1
    if fast:
        price *= 2
    if batch:
        price *= 0.5
    if us_only:
        price *= 1.1
    return price
```

**1. The 0.1 constant is wrong for several models.** A cache read, which retrieves content stored by prompt caching, costs 0.025x base input on Claude Fable 5.2, Mythos 5.2, Fable 5.1 and Mythos 5.1. It costs 0.05x on Claude Opus 5.6, Opus 5.5, Sonnet 5.6 and Sonnet 5.5. Only the remaining models use 0.1x, so look it up by model.

**2. Reject `batch=True` with `fast=True`.** Fast mode, the premium option for higher output speed, is unavailable with the asynchronous Batch API. Stacking the cache and data residency multipliers on fast mode prices is correct.

**3. Add a platform argument.** Claude Opus 5.6 fast mode costs $8 input and $40 output on Claude Models on Google Cloud (Anthropic managed), but Google Cloud sets the price on the Google managed offering.

**4. Guard `us_only`.** It models `inference_geo: "us"`. Models before Claude 4.6 always use standard pricing and return a 400 error when the parameter is sent.

**5. Make callers choose the rate by prompt length for Claude Haiku 5.5.** Its batch input / output prices are $0.05 / $0.25 for prompts up to 100,000 tokens and $0.25 / $1.25 above that.